**How to request a response with thinking in Python (Messages API)**

Thinking lets Claude reason through a problem before it answers. These steps request it from `claude-opus-5-6` with the Anthropic Python SDK.

1. Set `thinking` to `{"type": "adaptive"}`. Adaptive thinking lets the amount of reasoning fit the request.
2. Choose a `max_tokens` value with room for two things. Thinking counts toward this limit, so it has to cover the reasoning as well as the answer. The example uses 16000.
3. Loop over `response.content` and select blocks by their `type`. The first block is not always the answer.

```python
import anthropic

client = anthropic.Anthropic()

prompt = (
    "A $120 jacket is 25% off, and I have a $15 coupon. Sales "
    "tax is 8%. Which should the store apply first for the "
    "lowest total, and what do I pay?"
)

response = client.messages.create(
    model="claude-opus-5-6",
    max_tokens=16000,
    thinking={"type": "adaptive"},
    messages=[{"role": "user", "content": prompt}],
)

for block in response.content:
    if block.type == "text":
        print(block.text)
```

A response to this request can look like the following:

```json
{
  "content": [
    {
      "type": "thinking",
      "thinking": "",
      "signature": "EosnCkYICxIMMb3LzNrMu..."
    },
    {
      "type": "text",
      "text": "**Apply the 25% discount first, then the $15 coupon.** You'll pay **$81.00**. ..."
    }
  ]
}
```

Two blocks came back. The first is a `thinking` block whose `thinking` string is empty, because the text of the reasoning is hidden by default. It still carries a `signature`. The second is the `text` block with the answer, and it is the only one that the loop prints.